The `.env` file of a Docker Compose stack for self-hosted Claude Managed Agents accepts two idle-time variables. `CMA_SANDBOX_MAX_IDLE` is how long a sandbox keeps running after a turn, with a default of 1 minute. `CMA_SANDBOX_WORKSPACE_KEEP` is how long an idle session keeps its volume of `/workspace` files, written in days or hours:

```bash
CMA_SANDBOX_WORKSPACE_KEEP=30d
```

A value such as `12h` expresses the period in hours.